**Q:** I'm putting together slides on how engineering teams took up Claude Code and would like a quote from someone at Ramp. Did anyone there comment publicly, and what exactly did they say?

**A:** Austin Ray, Senior Software Engineer at Ramp, said: "When we discovered Claude Code, our teams immediately recognized its potential and integrated it into our workflows." The quotation appears in Anthropic's article "Optimize code performance quickly," dated October 6, 2025, which presents Ramp as a company using Claude Code to accelerate delivery across hundreds of services. Claude Code is Anthropic's agentic coding tool for the terminal. Next to Ray's comment, the article reported 50% weekly active usage across Ramp's engineering teams.